**Q: How can I tell what Claude Tag has scheduled in our channel? I'm worried the time zone is off.**

Ask Claude in the channel. Claude Tag lists a channel's routines, the tasks it runs on a schedule, when someone asks for them. The list shows the day and time Claude scheduled for each routine. Compare those times with what your team intended, and you can confirm whether the time zone is right. This is a useful check after setting up a weekly status digest, since the setup message is where the day and time zone get set.